**Technical Briefing: How Atlassian Teamwork Graph CLI Is Put Together**

*Subject:* Atlassian Teamwork Graph CLI, a plugin for Claude Code in the Claude marketplace.

*What gets installed.* No binary ships inside the plugin. What the plugin does is install a command-line interface (CLI), which its listing describes as lightweight.

*How authentication works.* The installed CLI is the component responsible for authentication, and it uses OAuth for this.

*What powers it.* The plugin runs on Atlassian's context graph. This graph maps people, content, activities, and relationships across the tools a user works in, and it does so in a permission-aware way. According to the listing, the mapping is what allows an agent to query and act across the whole organization from the terminal.

*How far it reaches beyond Atlassian.* The plugin is not confined to Atlassian products. It also links Claude Code to the third-party data sources a user has connected. The listing names four as examples rather than as a complete list:

- Google Drive
- Slack
- GitHub
- Salesforce

*How the parts relate.* The plugin installs the CLI, the CLI takes care of OAuth authentication, and Atlassian's context graph supplies the permission-aware map of people, content, activities, and relationships across tools. Through Teamwork Graph CLI, Claude Code is connected both to Atlassian's own products and to a user's connected outside sources such as Slack or Salesforce.